Three steps restore Claude Code Remote Control (continuing a local session from another device) when a variable such as a custom `ANTHROPIC_BASE_URL` or `CLAUDE_CODE_USE_BEDROCK` has steered the session off the Anthropic API. Unset the variable, take it out of the settings `env` key if it was defined there, then restart the session. These steps apply to users with an eligible claude.ai login. The variable to target is identified in the message itself, which reads "Remote Control is only available when using Claude via api.anthropic.com".